Marta administers a mixed fleet of Macs and Windows laptops. An add-on her data engineers installed in Claude Code brings its own local tool server. She approved it using the add-on's root-folder variable, and it still won't start.

In the `allowedMcpServers` list of the JSON on the Enterprise Admin Console's **Claude Code** page, an entry that uses `${CLAUDE_PLUGIN_ROOT}` doesn't match. A plugin's local MCP server needs a `serverCommand` entry with the full path to the plugin's folder, which by default sits in each developer's home folder.

On macOS and Linux, Marta begins the path with `${HOME}`. On Windows, she uses forward slashes and begins with `C:/Users/${USERNAME}`, provided that this is the exact name of the home folder. The path contains the plugin's version, so she has to update the entry each time the plugin updates.